**Our Go service checks `Programs.Efs.Status` and, if it's `active`, assumes that every Enterprise Frontier Safeguards feature is on. That's enough, right?**

It isn't. A single Enterprise Frontier Safeguards (EFS) feature can turn `inactive` while the overall status on the Claude Platform user profile remains `active`. That overall field is `programs.efs.status`, written `Programs.Efs.Status` in Go and C#.

An approved customer could, for instance, show `active` overall while `cmek`, the feature that lets their traffic use an encryption key held by you or by them, shows `inactive`. Have the service read the `status` of the specific entry under `programs.efs.features` that it depends on, in addition to the overall value.